**How an MCP server asks the client for input**

In protocol versions `2025-03-26` through `2025-11-25` of the Model Context Protocol (MCP), a Streamable HTTP server could issue its own JSON-RPC requests over Server-Sent Events streams. Revision 2026-07-28 forbids that, on the response stream or any other stream. A server that needs sampling, elicitation or list-roots from the client now places those needs in its result as input requests. The pattern is Multi Round-Trip Requests (MRTR, SEP-2322), and the result type is `InputRequiredResult`.